**Q: A `claude-lock.json` file appeared after I ran the road trip planner setup. What's in it, and should I commit it?**

`claude-lock.json` is where `ant apply` records the ID of every resource it creates for the road trip planner quickstart, and the app reads those IDs from it. `ant apply` never touches a secret, which is why `setup.sh` takes a further step afterwards and puts the two vendor keys, for the National Park Service and Windy, into the Managed Agents vault as credentials.

Whether to commit the file depends on the repository. The anthropics/claude-quickstarts repository ignores it, since every reader creates their own resources. For a project of your own, the road trip planner README advises committing it.